`command`, `args`, `env` and `envHelper` on a `stdio` (local command) entry of `managedMcpServers` are marked "Consent required" in Claude Desktop on 3P. A value that a bootstrap server delivers for one of them applies only after the user approves it, unless machine-scoped device management set that bootstrap server's address. The `trustBootstrapDelivery` key overrides that default. A value set in an MDM profile, the local configuration file or the Enterprise Admin Console needs no approval.